**Where `disable_parallel_tool_use` belongs**

`disable_parallel_tool_use` turns off parallel tool calls in the Claude API, and it has to be on the request that returns the `tool_use` blocks. Putting it on a later request does nothing to tool calls that were already made. When the setting seems to be ignored, the likely cause is that it was set too late in the conversation.